**Where do I inspect tool output with Inference hooks?**

*I planned to scan tool results in the tool call frame, but I only see inputs.*

The tool call frame, which Inference hooks (Claude Enterprise only) send to your AI security server when Claude calls tools, carries each call's arguments and no results. Output becomes visible to you only once it goes back to Claude, in a later prompt frame (the request holding the conversation transcript). It usually appears there as a `tool_result` block.

Two caveats apply. In Claude Code and Cowork, a result that comes in while Claude is busy with something else can be delivered as a `text` block inside a `user` message, so scan those blocks too. Also, some results are swapped for a placeholder or omitted altogether.